# Questions about endpoints, scopes and SSH for Claude Desktop on Vertex AI

These answers apply to Claude Desktop on 3P, meaning Claude Desktop with third-party inference, on Google Cloud's Agent Platform (formerly Vertex AI).

**Which key says where my models are?**
`inferenceVertexRegion`, a string available since 1.2581.0, is the GCP region where your Vertex AI Claude models are deployed, for example `us-east5`.

**Do I need `inferenceVertexBaseUrl`?**
Only if you use a Private Service Connect endpoint, which is what this string (since 1.2581.0) holds.

**Our bootstrap server sends a base URL, yet the app ignores it. Why?**
One cause is origin pinning. Claude Desktop drops a bootstrap-delivered `inferenceVertexBaseUrl` whose origin differs from the origin of `bootstrapUrl`. The restriction goes away when `bootstrapOidc` is set, and a value placed in an MDM profile, the local configuration file or the Enterprise Admin Console is never subject to it. The key is also consent required, so a bootstrap-delivered value may be waiting for the user's approval.

**What scopes does Google sign-in request?**
The default uses claude.api, or cloud-platform when the provider is Vertex AI. `inferenceVertexOAuthScopes` (since 1.2581.0) replaces the default with your own space-separated list.

**Does the Google sign-in carry over to Code sessions over SSH?**
That depends on the offering and on the scopes. With Claude Models on Google Cloud, which Anthropic manages, and its default scopes, SSH sessions use the sign-in that `inferenceVertexOAuthClientId` enables. On Vertex AI, or once the scopes are wider, the token does not leave the local computer.

**What do users do when the token stays local?**
Each of them runs the following on each Linux or macOS host:

```bash
gcloud auth application-default login --no-launch-browser
```